A travel-booking developer, Marco, wants his interface inside Claude to stop showing "Opening hotel page…" when someone changes their mind and closes the prompt that asks whether to leave for the hotel's site. At the moment the message just stays on screen.

His interface is an MCP App, and it opens pages by sending a `ui/open-link` request, which makes Claude display the **Open external link** confirmation modal. The user has two choices there. Confirming opens the link in a new tab. Dismissing the modal, on the web and in Claude Desktop, returns a result with `isError: true`. Marco should read the result of each request, and when `isError` is `true`, clear the "Opening" message and put the button back in its normal state so the traveler can try again.